**I checked the memory store by hand. Is that proof enough?**

*My Claude agent's eval score depends on a memory store it writes to. I opened the store directly and it accepts data, so the wiring's good, right?*

That shows the store works, but it doesn't show that the eval reaches it. The probe has to use the same path the eval uses: write a value, then read that value back through the eval's own route. A successful round trip proves the mechanism takes effect end-to-end. It is a one-off check, and it belongs before you trust any score, the baseline included, and before round 1 of a hill-climb. Should the eval later look as though memory does nothing, inspect this wiring before deciding that the model can't use it.